# Letter to a colleague before a first Docker Compose upgrade of self-hosted Claude Managed Agents

Dear Priya,

You will be working with two Compose directories on Thursday, the old release's and the new one's. The preparation commands extract the new release with `tar`, run `keep-names.sh`, which records your database and volume names in `.env`, and copy files with `cp`. Here is what to do if one of them complains.

Before any retry, put your edits to the new `.env` and `compose.config.yaml` somewhere safe. Those commands replace both files each time they run. Stay in the same terminal, too.

A `tar` error means fixing the cause and running every preparation command again. An error from `keep-names.sh` or `cp` calls for less: do what the message says, go to the old Compose directory, and repeat only those two commands. Please leave the archive alone in that case, since a second extraction erases any fix you made to the new `docker-compose.yml`.

You may be tempted to type `CMA_PG_USER` into `.env` yourself. During an upgrade, names go in by hand only when the script's error asks for them, and they go in the old `.env`. If that variable is the only one present, or a volume name is wrong, the stack comes up on an empty database.

One more file is easy to miss. When `keep-names.sh` failed or never ran on the first try, carry your settings across from the old directory, using the new directory's full path:

```bash
cp compose.config.yaml "<new-directory>/"
```

A server without that file starts on default settings and gives you no warning. After copying, redo the edits that the new release needs.

Good luck,
Tomas